**Q: I'm reading the Zoom plugin's Windows recording sample and see `CanStartRecording(false, 0)`. I take it `false` picks local recording and `0` means me. Is that right?**

Yes. In the partner-built Zoom plugin's Windows Meeting SDK example (anthropics/knowledge-work-plugins), `false` selects local recording and `0` stands for the current user. Local recording saves the meeting's video and audio to disk as MP4 files. That call is the second of two checks. The example first calls `IsSupportLocalRecording()` on the `IMeetingRecordingController` and returns false if local recording isn't supported.

```cpp
if (!g_recordController->IsSupportLocalRecording()) {
    std::cout << "Local recording not supported" << std::endl;
    return false;
}

// false = local recording, 0 = current user
SDKError err = g_recordController->CanStartRecording(false, 0);
```

Both checks sit inside the example's `canStartRecording()` function.